The fsi-strip-profile skill from Anthropic's anthropics/financial-services repository requires Claude to examine the rendered image of each company profile slide before proceeding. The review has four checks: text overlap, text cutoff, charts staying within their containers with all axis labels visible, and quadrant integrity, meaning no content bleeds into an adjacent quadrant. Specific issues named for every page include table rows colliding with text below, cut-off x-axis labels, titles or legends overlapping content, and footer/source text colliding with main content.